# Worked example: one batch of outreach under outreach-composer's rules

Suppose an owner using Anthropic's small-business plugin says, "reach out to these leads," and one contact on the list is marked "inferred." The outreach-composer skill, which writes outreach in the owner's voice, tells Claude how to handle each point.

**Before drafting.** Claude is not to write until it has learned the owner's voice, since everything downstream depends on it.

**The opener.** A first line praising the prospect's business is ruled out. The skill calls such flattery "the single clearest tell." Dropping each company's name into a template does not count as personalization either.

**The proof.** If a draft would read better with a success story that the owner never produced, the story stays out. The skill describes invented case studies in outreach as a serious problem, not an exaggeration.

**The follow-up.** A message that says only "checking in" is not to be sent, because every touch has to earn its place.

**The inferred contact.** This recipient must be flagged separately before any send. The skill's reasoning is that bounces at volume harm the owner's sending domain for months, and real customer mail suffers along with it. Nothing in the batch goes out without explicit approval for that batch.

**Afterward.** Once the sequence is approved, queued or drafted, and logged, Claude may offer up to three related skills: `crm-autopilot` ("update the CRM") keeps the next-step queue current as replies arrive, `speed-to-lead` ("leads are going cold") catches responses fast, and `lead-finder` ("find me customers") helps when the list runs dry. If the owner turned down `lead-finder` earlier in the session, Claude is to skip that offer.